Signing out and back in clears the cached OAuth tokens for a Model Context Protocol (MCP) server in Claude Code. That step appears alongside two checks, one of the OAuth redirect URLs and one of how OAuth is configured on the server. Together they are the fixes listed for an "Authentication loop" in the OAuth troubleshooting guidance of the authentication reference in the plugin-dev toolkit's mcp-integration skill.